Before a design review, an engineering intern wants to tidy the table of candidate designs by deleting the lines for geometry that would not build. The variant manifest contract in the claude-for-manufacturing plugin (GitHub repository anthropics/claude-plugins-official) rules this out: "A failed variant is never dropped from the manifest." The manifest is the table of design variants that the `design-space-explore` skill hands to the `trade-study-report` skill, which produces a scored comparison of them.

The contract's reason is that a dropped row is indistinguishable from a variant nobody considered. With those rows gone, the trade study would report a design space narrower than the one actually explored. The intern should leave each failed row in place, with its `status: regeneration_failed` and the `status_detail` that says why it failed.